Firmware for a line of smart thermostats includes hundreds of config files. An engineer wants an agent to locate every YAML file, identify which ones still mention an old sensor ID, and then run the validation script. His current workaround pastes directory listings into the prompt by hand.

With Claude Managed Agents, `agent_toolset_20260401` supplies a tool for each step. `glob` does fast file pattern matching with glob patterns, so it finds the YAML files by name. `grep` searches text using regex patterns, so it finds the sensor ID inside them. `bash` executes bash commands in a shell session, which covers the validation script.

Anthropic runs these on the session's container in a `cloud` environment, and the engineer's own worker supplies and runs them in a `self_hosted` one. Enabling the bare toolset also turns on `web_fetch` and `web_search`, so he disables both in `configs`.